Publications, trials, drugs, regulatory approvals, genes and patents each get their own data collection, called a "Core," in one connector for Claude. The six are named BioMedCore, TrialCore, DrugCore, RegulatoryCore, GeneCore and PatentCore, and the last of these, the patent collection, is in Preview. This six-Core arrangement is how the Amass Connector organizes its life science data.